An application deployed to the cloud needs its Claude API key at runtime, yet the key shouldn't be exposed along the way. Local-style dotenv (`.env`) files are the less favored choice in that setting; encrypted secret storage is preferred. Hosts such as AWS, GCP, Azure, Vercel and Heroku document how to add the key and share it with the app. The recommended pattern is to keep the key in the provider's secret management solution and deliver it through an environment variable.